**If I send a contract through the RIA Sign plugin for Claude, my client has to download an app and make an account first, right? He's not very technical and I'm worried he'll give up.**

No, he won't need either one. With RIA Sign, the signer receives the signature request on WhatsApp and can sign in one of two places: inside a native WhatsApp Flow, or on a mobile web page. Neither route requires installing an app or creating an account. The account requirement falls on you as the sender, since the plugin authenticates with OAuth against your own RIA Sign account. Your client only has to open the WhatsApp request and sign.